To describe one private-market holding for a client review, an advisor's brief needs to say what the fund is and where the money stands. That means its name, manager, strategy such as private credit or real estate, and whether it is a drawdown commitment or an evergreen/interval fund. It also means the amount committed, the amount called to date, the net asset value and the unfunded remainder, with as-of dates attached to the first three amounts. This is the per-position list that the `/alts-brief` skill in Anthropic's Claude for Financial Advisors plugin has Claude query from connected alts platforms.